**`slack_alias` in `ccr_agent_updated`**

`slack_alias` is an optional field on `ccr_agent_updated`, the Compliance API activity (from `GET /v1/compliance/activities`) that records configuration updates to a Claude Code agent. It contains the agent's Slack trigger word after the update, and it is present only when the update changed that word. An empty value means the agent responds to bare "@Claude" mentions, as in this excerpt:

```json
{
  "type": "ccr_agent_updated",
  "agent_id": "cagt_01HX...",
  "slack_alias": ""
}
```